**Two places to run computer use: the Claude Code CLI and the Desktop app**

Computer use is the capability that lets Claude work a graphical interface the way a person would, by opening apps, clicking, typing and viewing the screen. It exists in both the Claude Code CLI and the Desktop app. The capability is the same in each, and the two differ in platform support and in how they're configured.

Platform support is the larger difference. The Desktop app runs computer use on macOS and Windows. The CLI is limited to macOS and needs macOS 14 or later. A Windows user who runs `/mcp` in the CLI won't find the `computer-use` server, and the remedy is to use computer use in the Desktop app.

Configuration differs too. Desktop comes with a graphical settings page, where a toggle enables the feature and a **Denied apps** list records the apps that you've denied. In the CLI, computer use is a built-in MCP server called `computer-use`, off by default and enabled in `/mcp`. With Claude Code v2.1.339 or later, the CLI uses the Desktop app's denied apps list.

The CLI server has further conditions. The session must be interactive, which rules out the `-p` flag, and authentication must go through claude.ai and not a third-party provider such as Microsoft Foundry. The plan must be Pro, Max or Ultra, or else Team or Enterprise, where the feature is in public beta. On those two plans, `computer-use` appears only with Claude Code v2.1.336 or later and after an Owner has turned it on for the organization.